**A "Trust bootstrap-delivered settings" switch showed up after I typed our Claude for Government URL into Claude Desktop. Should I flip it on?**

Keep it off. The switch, which corresponds to the `trustBootstrapDelivery` key, appears in Claude Desktop's configuration window as soon as **Bootstrap config URL** holds a value. Turning it on makes the app accept whatever your Claude for Government host delivers without prompting, and that includes connectors and helper scripts that run on the device. The app grants this same level of trust when the bootstrap address arrives through machine-wide device management. If you decide to enable it anyway, verify beforehand that the bootstrap address is on your Claude for Government host.